Hundreds of keyword rules route messages in a florist's ordering chat: "track" triggers the delivery lookup, "change" triggers the address update. A message such as "Has Mum's bouquet left yet?" matches nothing.

Tool use on the Claude API divides this work differently. The developer specifies which operations are available and what shape their inputs and outputs take. Claude determines, from the conversation, when to call them and how.

Integration follows the same steps as any typed interface:

- **Define the schema** for each operation, such as a delivery lookup that takes an order number.
- **Handle the callback** when a response contains a `tool_use` block with a tool name and arguments.
- **Return a result** in a `tool_result` block on the next request.

What differs from a classical API is the caller. A language model picks the function, which is the job the keyword rules were doing.